The identity team at a retail chain has registered a new OAuth application and published a different URL for renewing tokens. Farah, a platform engineer, must update a stored MCP server credential with both and asks what the update will do to it.

Both values belong to the `auth.mcp_oauth.refresh` block of the `anthropic_beta_vault_credential` resource in the Anthropic Terraform provider. `client_id` is the OAuth client ID used when refreshing the access token, and it can't be changed after the credential is created. `token_endpoint` is a sensitive string holding the token endpoint URL used to refresh the access token. Neither argument can be updated in place. If Farah changes either one, Terraform destroys the credential and re-creates it, so she treats her update as a replacement. These are the two lines she edits inside `refresh`:

```terraform
client_id      = "new_example_client_id"
token_endpoint = "https://auth.example.com/token"
```